**Q: New to Claude Code. I turned on `acceptEdits` so it would stop asking about file edits, yet it still asks before writing to `.git` or `.claude`. Is that a bug?**

No. Those are protected paths, a small set of paths that hold repository state and Claude's own configuration. Each Claude Code permission mode has its own rule for writes to them:

| Mode | Protected-path writes |
| :- | :- |
| `default` (Manual), `acceptEdits` | Prompted |
| `auto` | Routed to the classifier model, which decides |
| `dontAsk` | Denied |
| `bypassPermissions` | Allowed |

So `acceptEdits` runs ordinary file edits without asking but still prompts for protected paths. In `plan` mode the outcome varies with whether bypass permissions are available and whether the classifier reviews commands. `bypassPermissions` is meant for isolated containers and VMs only.